Two recovery routes exist after the Claude Tag API, a beta for Claude Enterprise organizations only, refuses a setting for a Slack channel it has just set up. Once the bad value is fixed, the caller can repeat the setup request or change the channel's settings, since the channel is still set up but holds nothing stored. The message follows the pattern `settings.{setting}: {reason}`, such as "settings.model: must be a model the organization is offered". This `400` response has the code `slack_channel_set_up_settings_refused`.